A Claude API request that sets `thinking: {type: "enabled"}`, the manual form of extended thinking, returns an error if it also requires a tool call. This holds on models that otherwise allow forcing. Adaptive thinking has no such conflict on those models and can be used in the same request. The setting at issue is forced tool use: a `tool_choice` whose type is `tool` (a tool you name) or `any` (a tool Claude selects).